Claude Enterprise Chat and Claude Cowork let admins restrict which actions are available within each connector, org-wide and per role. Admins can allow drafting docs but never automatically sending them, or allow reads and searches but never deletes. Anthropic Deputy CISO Jason Clinton says an agent will never attempt an action that isn't in its tool list. He warns that Claude in Chrome and Claude Code enable more degrees of freedom and are more risky if not governed well: an agent could use an engineer's browser or command line CSP (cloud service provider) tool to delete a production resource.